A billing script written by Sakura Abdullah fails with an integer parsing error on `"12050.5"`, and on another day it shows a heavy user at zero spend. Both symptoms come from `period_to_date_spend`, a field of the `spend_summary` in a Claude API spend limit increase request. It is the member's spend so far in the current period, as a non-negative decimal string in minor units of the currency (cents for USD).

Metered usage is not rounded to whole cents, so the value may carry up to three decimal places and needs decimal parsing; `"12050.5"` is 12,050.5 cents. The field also reads as `"0"` when the spend reading is temporarily unavailable, so a zero does not prove the member spent nothing.